A Workspace object in the example response for the Claude API's List Workspaces endpoint (`GET /v1/organizations/workspaces`) has eleven fields. Its `id` begins with `wrkspc_`, `external_key_id` with `ekey_`, and `user_profile_id` with `uprof_`. The `type` is `"workspace"`, and `data_residency` nests three geo fields.

```json
{
  "id": "wrkspc_01AbCdEfGhJkLmNpQrStUvWx",
  "archived_at": "2024-11-01T23:59:27.427722Z",
  "compartment_id": "f8a7b6c5-4d3e-4f1a-8b9c-0d1e2f3a4b5c",
  "created_at": "2024-10-30T23:58:27.427722Z",
  "data_residency": {
    "allowed_inference_geos": "unrestricted",
    "default_inference_geo": "global",
    "workspace_geo": "us"
  },
  "display_color": "#6C5BB9",
  "external_key_id": "ekey_01SDCCSbTxrXDpWc1phhtcfK",
  "name": "Workspace Name",
  "tags": {
    "env": "prod",
    "team": "platform"
  },
  "type": "workspace",
  "user_profile_id": "uprof_01SDCCSbTxrXDpWc1phhtcfK"
}
```